**Q: I'd like an API key to pull usage and cost numbers for our Claude for Government organization. I'm an Owner, not the Primary Owner. Do I need to ask someone else to make it?**

No, you can create it yourself. What you want is an Admin API key that reads **Usage and cost reports**. Claude for Government release 2026.11.12.1 changed who can create that kind of key: any Owner or Primary Owner of the organization can. A tenant administrator can also create one while acting as an Owner in that organization. As an Owner you already meet the requirement, and the key doesn't have to come from the Primary Owner.